**Bringing earlier research work into Claude**

A researcher who expects to find saved work from the standalone app already in Claude won't see it arrive on its own, although it hasn't been deleted. The step that adds it to Claude is at claude.ai/move-claude-science. It is needed because Enterprise access ended on January 8, 2027, and everyone else's on December 16, 2026, with the closing of the Claude Science desktop app. Claude Science itself continues as part of Claude.